The `auth` object in a Claude API vault credential response describes how the credential authenticates without exposing its secret. For a static bearer credential, a sample response from the beta Update a Credential endpoint (`anthropic-beta: managed-agents-2026-04-01`) shows just two keys: the `type` and the `mcp_server_url`. The stored bearer token is missing on purpose, since sensitive fields of a vault credential are never returned in responses.

```json
{
  "auth": {
    "mcp_server_url": "https://example-server.modelcontextprotocol.io/sse",
    "type": "static_bearer"
  }
}
```